**The `cloud-platform` scope in Claude Tag federated connections**

`https://www.googleapis.com/auth/cloud-platform` is the OAuth scope that Claude Tag's federated agent access requests whenever it exchanges a token for a connected Google Cloud identity. The exchange asks for this scope every time, and no setting changes it. Google Cloud APIs accept it, so on those APIs IAM determines what the resulting credential is able to do. Google APIs that need an OAuth scope of their own, such as Drive, Calendar, and Gmail, answer 403 for insufficient scopes.